The Model Context Protocol (MCP) module of the Claude Academy course "Claude with Amazon Bedrock" begins by introducing MCP, then covers MCP clients, project setup, defining tools with MCP, the server inspector and implementing a client. It continues with defining resources, accessing resources, defining prompts and prompts in the client. An MCP review lesson and a quiz finish the module.